**Q: I assume the Anthropic and Andela "Scheduled tasks" webinar is only demos, with nothing on how the feature works. Correct?**

No. The webinar, scheduled for Dec 22, 2026, lists "How scheduled tasks work" as the first thing attendees will learn. Scheduled tasks are a way to have Claude run recurring work on a schedule, and this part of the session covers two points. One is what happens each time a task runs. The other is why everything a task needs belongs in the instructions that the user writes for it. Live demos are also on the agenda, as a separate topic from this explanation of the mechanics.